**Code review: settings change for a new MCP integration on self-hosted Claude Managed Agents**

The pull request connects agents on our self-hosted Claude Managed Agents server to a Model Context Protocol (MCP) server, the service that gives agents tools for our internal wiki. The MCP server authenticates with OAuth. Proposed settings:

```yaml
mcp:
  allowed_hostnames:
    - mcp.example.com:443
```

**Comment 1, on the host entry.** Pinning port 443 is right, since that machine runs other services. Without a port, anyone able to save an agent could aim it at any port on the host.

**Comment 2, on credentials.** The description doesn't say where the tokens will live. Claude Managed Agents keeps the credentials that MCP servers require in vaults, and OAuth tokens go in an `mcp_oauth` vault credential. Our server accepts that credential only if it has an encryption key or a secret manager; the Kubernetes and Docker Compose installs set the key. Please also add the token endpoint's exact hostname to `mcp.allowed_hostnames`. Otherwise the access token can't be refreshed, and the agent loses access once it expires.

**Comment 3, on result size.** The description assumes the agent reads every wiki page a tool returns. That isn't guaranteed. The server keeps as much as 8 MiB per MCP tool result, but long results get shortened, so the model may read just a fraction of what was kept. Please drop that assumption from the description.

**Comment 4, on storage.** You mentioned wanting to retain less per call than the 8 MiB maximum. The control for that is `mcp.max_result_bytes` in the MCP server settings: reduce it, and the server stores less of each result. Edit the existing `mcp` section instead of adding a second one, then apply the change.